**Scripts and a model-based auditor already went over our Claude eval's cases. Does a person still need to look at them?**

Yes, have someone read a handful of the raw cases directly. A second pair of human eyes catches things that no checklist does, and your script and auditor prompt are both built around lists of problems that someone anticipated. The ask is small: a few cases as they're stored, alongside the close read of the twenty-to-fifty-case sample. If an assistant is running the audit for you, read several cases yourself instead of relying only on its findings.